**Why can't I answer this `tool_use` block with a running status?**

*I believed any call to my custom tool could go async on the Claude Messages API. With programmatic tool calling enabled, some calls have a `caller` field that mentions code execution. Are those different?*

They are. With programmatic tool calling, code that Claude runs can call your tools. A `tool_use` block whose `caller` field names code execution came from that code, and such a call can't be async. Answering first with `status: "running"` and finishing later isn't an option for it, so give it a final result.

Your other async work can still report in. If an earlier call that you marked as running has completed, its late result can go in the same `user` message as that final result.